# Risk register: self-hosted Claude Managed Agents with PostgreSQL and a model gateway

The deployment runs on Kubernetes with `store.backend: postgres`, `inference.provider: gateway`, and the gateway format `anthropic-messages`.

## Risk 1: stored credentials become unrecoverable
**Trigger:** the only copy of `store.credentials_encryption_key`, the key that encrypts credentials in the database, is deleted or overwritten.
**Effect:** every credential encrypted with that key is lost.
**Control:** keep more than one copy of the key.

## Risk 2: someone removes the key and relies on the plain-text option
**Trigger:** an operator sets `store.allow_unencrypted_credentials` to `true` and drops the key.
**Effect:** the requirement remains, because our database has already had a key. It would also remain on Docker Compose, with `git.allowed_hostnames` set, or with OAuth credentials stored without a secret manager.
**Control:** leave the key in place. The Kubernetes Secret with the server's keys needs its `CMA_STORE__CREDENTIALS_ENCRYPTION_KEY` entry in any case, even where the entry is empty.

## Risk 3: all model calls fail
**Trigger:** the gateway starts rejecting `metadata.user_id`.
**Effect:** no model call succeeds. The server always sends the field for this format, as it does on `anthropic` and `foundry`, and no setting turns it off. The value is `inference.metadata.user_id`, printed in the startup log, or `cma-server` when unset.
**Control:** test gateway rule changes against calls that carry the field.

## Risk 4: creator headers are forwarded or misused
**Trigger:** we meter per person with `{ from: creator_subject }` and `{ from: creator_issuer }` in `inference.headers`. These carry the session creator's single sign-on subject and the identity provider's `issuer_url`, or `server` and `cma` for the server API key.
**Effect:** a subject can be an email address. The server omits these headers only on calls to an inference provider's own hostname.
**Control:** the gateway strips both before forwarding and never grants access based on them.